**We hire outside the United States. My understanding is that the at-will and 401(k) language in the job-post-builder offer letter template is US-specific and shouldn't be kept as is. Correct?**

Yes, that is right. The offer letter template in the job-post-builder skill of Anthropic's Small Business plugin identifies three default clauses as US terms: at-will employment, FLSA exempt status and the 401(k) mentioned among the sample benefits. Outside the US, the template says, "they are placeholders for the equivalent local terms, not defaults." For a hire in another country, each of the three marks a spot where the local equivalent belongs. The template also requires review by qualified legal counsel before use, because employment law varies by jurisdiction.